"Claude for personal use" is a collection of learning material on Claude Academy, found at academy.claude.com/collections/claude-for-you. It is written for an individual who wants Claude to become part of how they think, learn, and get things done. The collection begins at the earliest point possible, a person's very first conversation with Claude, and its opening group of items is labeled "Start here."